**Does Claude Duet get the full card number?**

The complete credit card number, known as the PAN, and the complete bank account number aren't given to Claude. What Claude Duet does see are shipping addresses and, for each saved payment method, its nickname, expiration date, card type and the final four digits of the card or account. That visibility comes from connecting Link, the Stripe wallet offered in the Claude Duet research preview to US Pro and Max users with a US payment method.